**Comparison: CRC validation and signature verification for Zoom webhooks**

The webhook server example in the Zoom plugin (partner-built folder of anthropics/knowledge-work-plugins) uses the webhook secret in two functions. Both compute an HMAC-SHA256 hash and encode it as hex, but they serve different purposes. CRC, short for Challenge-Response Check, is how Zoom validates an endpoint URL. Signature verification is how the server checks that a request really came from Zoom.

| | `handleCRC` | `verifySignature` |
|---|---|---|
| Input | `plainToken` from `req.body.payload` | Headers `x-zm-signature` and `x-zm-request-timestamp`, plus the body |
| Text that is hashed | The `plainToken` alone | `v0:${timestamp}:${JSON.stringify(req.body)}` |
| Prefix on the hash | None | `v0=` |
| Result | Status 200 with JSON `{ plainToken, encryptedToken }` | True if the computed value equals the signature header |

In the CRC case the server produces a value for Zoom to receive:

```javascript
const encryptedToken = crypto
  .createHmac('sha256', WEBHOOK_SECRET_TOKEN)
  .update(plainToken)
  .digest('hex');
```

In the signature case the server produces a value for its own comparison, ending with `return signature === computedSignature;`. It returns false without hashing anything when either header is missing.

Endpoint validation is not a one-time event. Zoom sends a validation request when a webhook URL is added or changed, and the server must respond within 3 seconds. The plugin's example also states that Zoom automatically revalidates webhook endpoints every 72 hours, and that 6 consecutive revalidation failures lead Zoom to disable the webhook.